**Preparing a local image for Claude in Python**

*New to this. I have a photo on my laptop that I want Claude to transcribe. How do I get it into a form I can put in the request?*

Convert it to a base64 string, which is a text encoding of the file's bytes. There are three steps: open the file in binary mode (`"rb"`), base64-encode the bytes, and decode the result to a UTF-8 string.

```python
import base64

def get_base64_encoded_image(image_path):
    with open(image_path, "rb") as image_file:
        base64_string = base64.b64encode(image_file.read()).decode("utf-8")
    return base64_string
```

The Claude Cookbook transcription recipe uses a helper like this with the Anthropic Python SDK. The returned string goes in the `data` field of the image block's `source` in your message to Claude.